A count of 2 is the expected result when checking that a Claude Code slash command's YAML frontmatter has both its opening and its closing `---` line:

```bash
head -n 20 .claude/commands/my-command.md | grep -c "^---"
```

Whether the file sits in the right place is answered with "Found" or "Missing" by `test -f .claude/commands/my-command.md && echo "Found" || echo "Missing"`, and `ls .claude/commands/*.md` shows which files carry the `.md` extension. All three checks come from the testing guide, testing-strategies.md, in the command-development skill of Anthropic's plugin-dev plugin.